**The last `client.messages.create` call in Python meta-summarization**

`client.messages.create` makes the closing request of meta-summarization, where Claude merges per-chunk summaries into one. Anthropic's Python SDK example passes four arguments: `model`, `max_tokens`, a `system` prompt, and one user message containing `final_summary_prompt` (the combining instructions plus the joined chunk summaries). The function then returns the text of the first content block whose type is `"text"`.

```python
response = client.messages.create(
    model=model,
    max_tokens=max_tokens,
    system="You are a legal expert that summarizes notes on one document.",
    messages=[
        {"role": "user", "content": final_summary_prompt},
    ],
)

return next(block.text for block in response.content if block.type == "text")
```